"What time is it right now?" is a question that Owen's shift-planning assistant for a bakery needs to answer precisely. It runs on Claude through Amazon Bedrock, and Claude might know the current date but not the exact time.

Owen can close the gap with a tool function, a plain Python function executed when Claude decides it needs additional information. This one returns the current timestamp:

```python
from datetime import datetime, timedelta

def get_current_datetime(date_format="%Y-%m-%d %H:%M:%S"):
    return datetime.now().strftime(date_format)
```

Short as it is, the function follows the key principles for tools. Its name, `get_current_datetime`, is descriptive. Its parameter, `date_format`, is well named and has a sensible default of `"%Y-%m-%d %H:%M:%S"`. It returns exactly what it promises. Owen's next step is to write a JSON Schema describing it, so that Claude knows its arguments and when to use it.